**Computer use: availability**

Computer use, the beta feature that lets Claude interpret screen content, move a cursor, click, and input text, is currently available only to Anthropic's commercial customers using the Anthropic API. Having API access is one of two conditions. The other is developer work: the feature must be built and enabled by a developer before anyone can use it to direct Claude on a computer.